**Discovery first, instructions later**

Making an Agent Skill available in the Claude API does not cause its complete instructions to be read right away. Take the PowerPoint Skill in a request to `claude-opus-5-6`: what Claude loads at startup is the Skill's name and description, the same metadata that listing Skills through the Skills API returns. That is how Claude determines which Skills it has. The full instructions are loaded afterward, once a task makes the Skill relevant. The metadata-only stage is level one of what is called progressive disclosure.